**Q: Does putting the exact title of a pull request into an MCP server evaluation question make it too easy?**

Yes. Anthropic's MCP Server Evaluation Guide, in the mcp-builder skill, counts a question as poor when a straightforward keyword search solves it, and its example is exactly this case:

```xml
<qa_pair>
   <question>Find the pull request with title "Add authentication feature" and tell me who created it.</question>
   <answer>developer123</answer>
</qa_pair>
```

Because the title is quoted, an LLM can search for it and read off the creator. The guide's objection is that answering takes no deep exploration or understanding, and nothing has to be synthesized or analyzed along the way.